# Troubleshooting a Python zoom tool for Claude

A zoom tool crops a region that Claude names in pixel coordinates and sends it back magnified. The fixes below come from the Claude Cookbook zoom tool recipe, which uses Pillow (`from PIL import Image as PILImage`).

**The crop shows the wrong area.** Images over a model's limits are downscaled on the server, and Claude's coordinates refer to that smaller image. The limits are 2576 pixels and 4784 visual tokens for high-resolution-tier models such as `claude-fable-5`, and 1568 of each on the standard tier. Resize before uploading, as the recipe's `prepare_image()` does, so coordinates match 1:1. The helper `resized_size()` computes the size Claude resizes to, and images already at that size are left alone:

```python
target = resized_size(image.width, image.height)
if (image.width, image.height) != target:
    image = image.resize(target, PILImage.Resampling.LANCZOS)
```

**The chart background is black.** The image had transparency and was flattened by `.convert("RGB")`. Paste it onto white:

```python
rgba = image.convert("RGBA")
background = PILImage.new("RGB", rgba.size, "white")
background.paste(rgba, mask=rgba.getchannel("A"))
```

**Requests become too large after several zooms.** Tool results accumulate in the conversation, and a handful of full-budget PNG crops of detailed charts can exceed the Claude API's 32 MB request limit. Return crops as JPEG.

**Thin colored lines look smeared.** With 4:2:0 subsampling, color detail is halved, which can blur 1-2 px lines in a magnified crop. Save JPEGs with `quality=92` and `subsampling=0`.

**The tool returns "Error: invalid region (need x1 < x2 and y1 < y2, within the image)".** The recipe's `handle_zoom()` does this by design. It clamps each coordinate to the viewed image, as in `max(0, min(x1, view_w))`, and when `x1 >= x2` or `y1 >= y2` afterwards it sends that text block as the tool result without raising.